A link created from the wrong organization is one that you can't move later. For that reason, don't change organizations in the Verification Portal for Claude Platform just to make a **Link account** button appear. Turn to Anthropic support or to an admin of all the organizations linked to yours in the portal. The button is absent for anyone who sees “You have view-only access here”.